A firmware team building smart thermostats wants its Claude Sonnet 5 code reviewer to list everything suspicious, because a later script ranks the results anyway. The current prompt asks the model to be conservative, and Claude Sonnet 5 might follow that closely enough to drop real low-severity bugs.

Anthropic recommends this prompt language for code review on Claude Sonnet 5:

```text
Report every issue you find, including ones you are uncertain about or consider low-severity. Do not filter for importance or confidence at this stage - a separate verification step will do that. Your goal here is coverage: it is better to surface a finding that later gets filtered out than to silently drop a real bug. For each finding, include your confidence level and an estimated severity so a downstream filter can rank them.
```

The wording makes coverage the goal, and the confidence and severity labels give the ranking script something to sort on.